**Our platform group creates a fresh AWS account for every new service. Will that pattern hit a wall with Claude user profiles on Bedrock?**

It can. Every AWS account that sends user profile IDs (the IDs that attribute requests to end customers) to Amazon Bedrock must be linked to the Anthropic organization that creates your profiles, and the Verification Portal limits how many accounts or projects you can link. When you reach that limit, contact your Anthropic account team to link more. The limit also covers Google Cloud projects for Claude Models on Google Cloud (Google managed). An AWS account that needs Enterprise Frontier Safeguards or zero data retention follows a different route: always start its link from AWS, and ask your account team how.